`createParamsBuilder.addMessage(response).addUserMessageOfContentBlockParams(toolResults)` is the step that updates the conversation in each iteration of a manual tool loop, using the beta types of the Anthropic Java SDK. The order is fixed. Claude's response goes in first and unchanged, with any thinking blocks still in it. Next comes one user message that holds one `tool_result` block for every `tool_use` block, a `tool_use` block being a tool call in that response. `toolResults` is a `List<BetaContentBlockParam>`.

```java
createParamsBuilder
    .addMessage(response)
    .addUserMessageOfContentBlockParams(toolResults);
```